`Background this session?` is the confirmation dialog Claude Code displays when you move a session to the background, for instance with `/background`, while work that can't follow it is running. A running monitor is one example of such work: backgrounding stops it. A backgrounded subagent that owns a monitor is stopped together with that monitor. The dialog appears before anything is stopped, so you decide whether to go ahead. Background sessions keep running with no terminal attached and are managed in agent view (`claude agents`), which is in research preview.